**Worked Example: A Weekly HubSpot Review with Windsor.ai for CRM**

Suppose a sales manager keeps the team's customer records in HubSpot and has added Windsor.ai for CRM, a Claude marketplace plugin that reports on and updates a CRM (customer relationship management system) through Windsor.ai. The review uses three of the plugin's slash commands:

```
/weekly-crm-summary
/new-leads
/duplicate-contacts
```

The first command gives the overall picture. It compares the last 7 days with the 7 days before them, covering new contacts, new deals, won deals, won revenue and open pipeline.

To see who arrived recently, the manager turns to `/new-leads`. This shows new leads and contacts from the last 7 days with their source, owner and stage, together with the leads that have no follow-up yet.

Cleanup comes third. `/duplicate-contacts` lists contacts sharing an email or a phone number, plus any contacts with no email.

Acting on these results is the job of the crm-manage skill, which makes confirmed changes in HubSpot, Salesforce, Pipedrive and GoHighLevel through Windsor.ai. It can create and update HubSpot contacts, companies, deals, tasks and notes, and it can associate records. The manager could therefore ask Claude to create a HubSpot task for a lead that lacks follow-up. In HubSpot the plugin can create, update and upsert contacts (update a contact that exists, or create one that does not), create companies, tasks and notes, and create and update deals.